A journalist covering technology and labor notices something unusual: an organization built an AI tool and then chose to throw away records that could show its impact. She wants the leadership's reasoning.

The organization is the National Domestic Workers Alliance (NDWA), which deletes conversation data from Ask Aya, its AI support tool built on Claude, after seven days. Co-founder and President Ai-jen Poo gave her reasoning in a Q&A with Anthropic. She said that trust in institutions, government, and politics is a big problem in the country right now. She argued that worker organizations like NDWA are among the last institutions that working people actually trust. "So it's worth not having that data, because that trust is worth more than anything," Poo said.